**The redirect to `pivot.claude.ai` after admin consent**

`pivot.claude.ai` is where the browser is redirected after an administrator responds to Microsoft Graph admin consent for Claude for Outlook. The consent link sets this destination:

```
redirect_uri=https://pivot.claude.ai/auth/callback
```

The redirect carries the consent outcome and nothing else. It never includes a token or an authorization code, which can be verified in a network capture.